**How do I scope the enum removal in a big Go codebase?**

*Before I estimate this ticket: which structs in the Claude Go SDK v2 changed, and which can I ignore?*

Start with the `Type` field of structs under `client.Beta`, where nearly all the changes are: Agents, Deployments, Deployment Runs, Dreams, Environments, Memory Stores, Sessions, User Profiles, and Vaults. The rule for API version `2026-10-21` is that a required field with one possible value now takes its type from the `shared/constant` package instead of having its own enum. If you have worked with `TextBlockParam.Type`, you know the pattern, since it was already typed that way. Optional fields are outside the change. `BetaManagedAgentsBashToolConfigParams.Type`, for example, keeps its enum, so code that sets it that way can stay.